To express an output format as a JSON schema in the Claude Messages API, a developer places the schema inside a map named `schema` and labels the surrounding object with `type: "json_schema"`. Those two fields are the whole object, which Anthropic's API reference names `JSONOutputFormat` and defines as follows:

```
JSONOutputFormat object
  type: "json_schema"
  schema: map[unknown]
```